**Q: I came across something called campaign-plan in Anthropic's Marketing plugin. What does it actually do?**

A: The campaign-plan skill is part of the Marketing plugin in Anthropic's knowledge-work-plugins GitHub repository. It generates a full marketing campaign brief that covers objectives, audience, messaging, channel strategy, a content calendar, and success metrics.

Its description names three kinds of situation where it fits. One is planning a product launch, a lead-gen (lead generation) push, or an awareness campaign. Another is needing a week-by-week content calendar that shows dependencies between pieces. The last is translating a marketing goal into a structured, executable plan.